**Q: Using Claude Models on Google Cloud (Anthropic managed) with the `ant` CLI. Do I set `--workspace-id` and `--base-url`?**

No, that platform has its own set of global flags. For Claude Models on Google Cloud (Anthropic managed), `ant` takes the `--google-cloud-*` flags in place of `--workspace-id` and `--base-url`. There are four of them:

- `--google-cloud-project`
- `--google-cloud-workspace-id`
- `--google-cloud-location`
- `--google-cloud-base-url`

So if you're adapting a command that passes a workspace through `--workspace-id` or changes the API address through `--base-url`, drop those flags and configure the command with the Google Cloud ones. The workspace setting is `--google-cloud-workspace-id`, the base URL setting is `--google-cloud-base-url`, and the other two cover the project and location.